An airline's rebooking chatbot routes conversations between Claude Sonnet 5.6 and another Claude model. The developer wrote a filter that strips out all earlier reasoning before each handoff, worried about paying for content that the next model can't use.

That filter is unnecessary. The reasoning lives in thinking blocks, and the Claude API sorts them out itself. When a router, a rollback or a fallback moves a conversation to or from Claude Sonnet 5.6, the API drops whichever thinking blocks the target model can't read, and it doesn't bill for the dropped ones.

The right approach is to delete the filter and keep sending the full history on every Messages API request, whichever model receives it. Blocks that the target model can read stay available to it, and the unreadable ones cost nothing.